**Need a template for a flat Agent Skill. What stays in `SKILL.md` and what becomes a link?**

Basic usage instructions stay in `SKILL.md`, the Skill's main file. Each further topic gets its own file and a labeled link straight from `SKILL.md`. Anthropic's good example looks like this:

```markdown
# SKILL.md

**Basic usage**: [instructions in SKILL.md]
**Advanced features**: See [advanced.md](advanced.md)
**API reference**: See [reference.md](reference.md)
**Examples**: See [examples.md](examples.md)
```

All three files are one hop away. The contrasting bad example has `SKILL.md` pointing to `advanced.md`, which merely points to `details.md`, where the actual information finally appears. That second hop is the problem: Claude might read a file only partially when another referenced file is what led to it.